**Must we buy Claude Enterprise to get Claude Code analytics?**

*A teammate insists that programmatic Claude Code metrics are a paid Enterprise perk. We only have a Claude Console organization on the Claude API.*

Your teammate is mistaken. The Claude Code Analytics API is meant for organizations like yours, and it is free for Claude Console organizations on the Claude API. One condition applies: your organization needs access to the Admin API, which the Claude Code Analytics API is part of. With that access in place, an organization admin creates a Console Admin API key on the Admin keys page of the Claude Console (https://platform.claude.com/keys/admin-keys). That key is the credential for your requests.